The field `"is_error": true` belongs on a Claude API tool result whenever the application ran a tool and the execution failed. A tool result is the `tool_result` message that answers Claude's `tool_use` block. The field looks like this:

```json
"is_error": true
```

It should be accompanied by an informative error message. Claude typically acknowledges the error and then does one of two things: it tries a different approach, or it asks for clarification.